**Is there a way to see whether Anthropic is successfully fetching my identity provider's signing keys? One issuer just shows null.**

Check `poll_status` on the Claude API's `FederationIssuer` object, which gives the live state of Anthropic's JWKS polling:

- `consecutive_failures`: consecutive fetch failures since the last success.
- `last_fetched_at`: when the last successful fetch completed.
- `next_poll_at`: when the next fetch is scheduled, or null if paused.

It is populated on both single-issuer retrieval and list responses, including for archived issuers. A null `poll_status` isn't necessarily a fault. It is typically null for issuers with `inline` keys, which have no polling, or when poll status is temporarily unavailable or polling has not started yet.